One slow courthouse search holds up three quick ones in a title company's property research app, and a single failed result upload ends the whole run. Each search is a custom tool, code that the client executes for a Claude Managed Agents (beta) agent.

The Python reference custom tool loop fits both symptoms: it answers calls side by side and retries failed sends. It creates its client with `AsyncAnthropic(max_retries=10)`, and its `send` helper repeats `sessions.events.send`, handling an `APIError` like this:

```python
status = getattr(error, "status_code", None) or 500
if status in (401, 403):
    raise
if status < 500 and status not in (408, 409, 429):
    return
await asyncio.sleep(10)
```

A 401 or 403 is raised. Other refusals that a retry cannot change, such as an archived session, are dropped. The rest are retried after 10 seconds. Python 3.11+ and `anthropic` 2.19.0+ are required.